**Q: I thought that since our Agent Proxy is self-hosted, the bearer token I saved under Claude Tag settings lives in our network. Doesn't it?**

It doesn't. Credentials you save in a bundle in **Organization settings > Claude Tag** (https://claude.ai/admin-settings/claude-tag) are stored by Anthropic, even when you run Claude Code's self-hosted Agent Proxy in your own network.

A static secret saved there, such as a bearer token, a password, or an AWS secret access key, goes to the proxy when a request needs it. The proxy can then add it to the session's request. If you want a secret kept on the proxy's side instead, use a secret reference.